A site reliability engineer noticed that his coding assistant knew the code but nothing about how the running system behaved, and he wondered whether anyone was trying to feed that information in. Sourcegraph was, according to Anthropic's case study. The company had launched an experimental project to bring more context sources, such as system monitoring metrics, into its integrated development environment. The goal was to enhance the accuracy and relevancy of code suggestions from Cody, Sourcegraph's AI coding assistant. The work was to take advantage of the 200K context window available in every Claude 3 model; a context window is the amount of input a model can take in at once. The case study presented the project as experimental and part of Sourcegraph's plans to expand Cody's capabilities.